**Q: I'm behind an office proxy and Claude Code's Remote Control gives me "The answer was not the server's. A proxy may have answered in its place." Do I need to log in again?**

Logging in isn't the listed fix; the thing to examine is your network path. Confirm that your proxy or network lets `api.anthropic.com` through. Once it does, run the Remote Control command again:

```
claude remote-control
```

As the wording of `The answer was not the server's. A proxy may have answered in its place.` suggests, the reply Claude Code received didn't come from the server, and a proxy may have responded instead.